**Two availability stages in one government announcement**

Early access and general availability both figured in a single Anthropic announcement for government users. The early access stage applied to a pair of products, Claude for Microsoft 365 and Claude Code CLI. General availability, the headline news of the announcement, applied to the offering named Claude for Government.